**Changing an agent's task partway through**

An agent is busy analyzing a file, and you decide that a bug fix matters more. Claude Managed Agents (beta) handles this with a pair of events: one halts the current work and the next supplies the new instruction. The halt is `user.interrupt`, and the instruction is a regular `user.message` placed after it. In Python, both fit in the `events` list of a single request:

```python
events = [
    {"type": "user.interrupt"},
    {
        "type": "user.message",
        "content": [{"type": "text", "text": "Instead, focus on fixing the bug in line 42."}],
    },
]
client.beta.sessions.events.send(session.id, events=events)
```